**How long a Claude Tag identity token lasts, by the numbers**

Ten minutes separate issue and expiry for the identity token, the JWT that Claude Tag uses to prove who it is in Federated agent access. Take a token issued at Unix time 1756600000. It expires at 1756600600, which is 600 seconds later. Its not-before time is 1756599985, 15 seconds ahead of issue; that offset reflects current behavior and may change. In the payload, the issue time is the `iat` claim, the expiry is `exp`, and the not-before time is `nbf`, all expressed in seconds since the Unix epoch.